Priya leads operations at a logistics firm whose engineers reach Claude Opus 5.6 through a cloud platform rather than directly from Anthropic. She has heard that the model's predictions of its own working time became more realistic, and she asks whether her team's route gets the improvement too.

Anthropic's changelog entry of December 21, 2026, titled "Better time estimates in Claude Opus 5.6 and Claude Sonnet 5.6," says, "It's on for the Claude API and cloud platforms." The feature is a short note that the API adds to the system prompt, the instructions that precede a conversation, telling Claude Opus 5.6 and Claude Sonnet 5.6 about how fast they write. Anthropic says this makes their time estimates closer to the actual time. The entry lists cloud platforms alongside the Claude API as places where the note is turned on.